The maintainer of a large, long-lived research software project wonders how to get an AI coding tool oriented in all that code. She already knows how to bring a new human programmer up to speed and suspects the same approach might carry over.

Brendan MacLean tried exactly that. He is a Claude Developer Ambassador whose lab, MacCoss Lab, is part of Anthropic's Claude for Open Source program. The lab has a methodology for onboarding new developers to its 700,000-line codebase, and MacLean applied it to Claude Code. According to the Claude Resources page, the methodology works on Claude Code too. His account of how he did it is titled "Onboarding Claude Code like a new developer: Lessons from 17 years of development."